Claude Opus 5.6 and Claude Sonnet 5.6 can each break code written for the matching 5.5 model. Moving from Claude Opus 5.5 to Claude Opus 5.6, one example is code that edits a conversation's system prompt, tools, or earlier messages. Moving from Claude Sonnet 5.5 to Claude Sonnet 5.6, those same edits can break, and so can code that turns thinking off. Each new model has its own migration checklist to work through before switching.